**Q: Worried about a change I'm about to make: my Go Managed Agent definition already has the agent toolset. Will wiring in MCP tools knock it out?**

It won't. `Tools` on `anthropic.BetaAgentNewParams` is a slice, and a Claude Managed Agent can carry the agent toolset and an MCP toolset together as separate elements. Leave your `OfAgentToolset20260401` element in place and follow it with an `OfMCPToolset` element:

```go
Tools: []anthropic.BetaAgentNewParamsToolUnion{
    {
        OfAgentToolset20260401: &anthropic.BetaManagedAgentsAgentToolset20260401Params{
            Configs: []anthropic.BetaManagedAgentsAgentToolConfigParamsUnion{
                {OfWebSearch: &anthropic.BetaManagedAgentsWebSearchToolConfigParams{Enabled: anthropic.Bool(false)}},
            },
        },
    },
    {
        OfMCPToolset: &anthropic.BetaManagedAgentsMCPToolsetParams{
            MCPServerName: "github",
        },
    },
},
```

Here the first element keeps its own configuration (web search switched off), and the second brings in the tools of the server declared as `"github"` in `MCPServers`. The whole definition goes to the beta call `client.Beta.Agents.New` in the Go SDK.